Schema complexity limits, which apply to structured outputs and strict tool use, were raised for Claude Sonnet 5.6 compared with Claude 5.5 and earlier models. A single request may now include 256 strict tools (tools marked `strict: true`), where those models allow 20. Claude Sonnet 5.6 isn't subject to the limits on optional parameters or on union-type parameters. Every other JSON Schema limitation stays in force on this model.